**Mismatched strict calls and the output token limit**

A mismatched strict call is a call under `strict: true` that doesn't fit its schema or that names a client tool not in the Claude API request. It can change how thinking behaves for the remainder of that request. Thinking that the response doesn't return can still count toward your output token limit. In addition, the response might contain no more thinking blocks. Both effects are possibilities and do not occur every time.